**Briefing: the OpenReplay plugin for Claude**

OpenReplay is one of the plugins listed in the Claude Marketplace, at claude.com/marketplace/plugins/openreplay. Its listing summarizes the purpose in one line, "Query and explore your replays and analytics," and offers an "Add to Claude" link for adding the plugin.

**How it is used.** According to the listing, the plugin lets a person query their OpenReplay data using natural language, which means ordinary written questions and requests.

**Sessions.** The first kind of work that the listing describes concerns user sessions. A user of the plugin can search for sessions and replay them.

**Cards.** The second kind of work is building interactive cards. The listing names five purposes for these cards:

1. Tracking trends.
2. Exploring web analytics.
3. Mapping user journeys.
4. Catching drop-offs with funnels, where a funnel is a sequence of steps and a drop-off is a point at which users leave that sequence.
5. Monitoring web vitals, errors, and slow queries.

**How the two parts fit.** The tagline's two nouns correspond to the two kinds of work. "Replays" matches the searching and replaying of user sessions, and "analytics" matches the interactive cards for trends, web analytics, journeys, funnels, and monitoring. Both concern the user's own OpenReplay data, which is what the natural-language queries are run against.